# Design Note: Streaming Chat with Auto-Resume and Fallback Models

**Context.** Our Ruby chat client streams Claude replies through the Anthropic Ruby SDK. It uses the beta `Anthropic::BetaAutoResumeMiddleware`, which continues a response that stopped at `max_tokens`, the server timeout or `pause_turn`, so that one call yields the complete turn. We also want refusals handled.

**Refusal handling.** `BetaRefusalFallbackMiddleware` is ruled out, because it cannot be combined with `BetaAutoResumeMiddleware`. We use the `fallbacks` request param, where it is available. One limit stays with this choice: once a turn has resumed, fallbacks are not tried.

**Display logic.** With auto-resume on, a fallback model doesn't continue the text that was already produced. It starts the text again, which means that text shown before a `fallback` block can be repeated after the block. The client follows three rules:

1. It iterates over the stream's events and does not use `stream.text`, because `stream.text` leaves the `fallback` block out.
2. When the `fallback` block arrives, it clears the text of this reply that has been displayed since the last tool result.
3. It sends the history back unchanged. Only the display is cleared.

**Usage accounting.** Under the middleware, `usage` holds the total for the turn. That holds when a single model served the turn. If more than one model served it, `usage` reports only the last of them, while `usage.iterations` covers every model involved. Our accounting code reads `usage.iterations` for those turns so that the earlier model's usage is counted.